# Planning note: MCP tunnels for three teams

**Background.** Our search, billing and support teams each work in their own Claude Console workspace, and each runs MCP servers in our private network. We want to reach those servers through MCP tunnels, which are in research preview on Claude Platform.

**Placement.** Tunnels are workspace-scoped. An admin opens `platform.claude.com/workspaces/default/resources/mcp-tunnels`, selects the team's workspace in the sidebar picker, and only then creates the tunnel, since it joins the workspace that is selected at that moment.

**Capacity.** The ceiling is 10 active tunnels, counted for the organization. One tunnel per team uses three of them and leaves seven.

**Naming.** The **Create tunnel** dialog, reached through **New tunnel**, requires a name. That name is what colleagues read in the tunnel list, on the detail page and in the agent MCP server picker, so we will use `search`, `billing` and `support`. Clicking **Create tunnel** provisions the tunnel and takes the admin to its detail page.

**Identity.** We will use programmatic access, in which the tunnel stack in our network authenticates through a Workload Identity Federation rule. None of the three workspaces is the organization's default, which adds two tasks per tunnel:

- Add the federation rule's service account to the team's workspace. Its workspace memberships are what the Tunnels API authorizes against.
- Provide the workspace ID when deploying. Search and billing deploy with Helm and set `api.wif.workspaceId`. Support deploys with Docker Compose and sets `ANTHROPIC_WORKSPACE_ID`.